The `connect` skill, part of the Timebase Historian plugin in the Claude marketplace, has two jobs according to its listing: it connects Claude Code to a Timebase Historian MCP (Model Context Protocol) server, and it fixes a connection that is not working. The listing says to use it when a user wants to add, set up or sign in to the Historian from Claude Code. Timebase Historian itself is a time series historian for industrial data.